# Design note: a bulk onboarding job for Claude Enterprise

This job invites a batch of new hires to a Claude Enterprise organization with the Admin API's `POST /v1/organizations/invites` endpoint. The following platform rules shape it.

**Input columns.** The job's role column accepts `user` or `managed`, the only two roles that the API can assign. Anyone who should become `owner`, `membership_admin` or `primary_owner` gets that role in claude.ai organization settings, after which the API cannot modify or remove them. There is no seat column, because the endpoint takes neither a seat nor a tier and assigns from the lowest tier with availability.

**Key scopes.** Creating invites needs `write:members`. Rows with `managed` also need `write:rbac_groups`, as those members draw their permissions from custom roles attached to their groups.

**Pacing.** Invite creation is limited to 1,200 requests per hour, in place of the shared limit. The job's other calls, such as status checks, fall under the 100 requests per minute that Admin API endpoints share per organization. Going over either limit produces 429 Too Many Requests.

**Running out of seats.** On a plan with a finite pool of purchased seats, creating an invite with no seat free returns 400, and nothing is bought. The job reports those rows to an administrator.

**Tracking.** Each created invite triggers an email and reads `pending`. It moves to `accepted` when the recipient accepts, or to `expired` when the server-assigned `expires_at` passes. People can also join through single sign-on where it is configured, so the invite list alone is not treated as the record of membership.